**Q: Do I have to switch to the Claude web app to start a design or a doc, or can I kick it off from Claude Code?**

You can start both from Claude Code. For a design, use this command, which is for Claude Design:

```
/design
```

For a doc, just ask Claude for one. Where it appears depends on how you're running Claude Code. On desktop, the doc opens in the side panel. In the terminal, Claude gives you a link to open it on the web. Designs and docs are kinds of artifacts, and artifacts are available in Claude Code on every plan that includes Claude Code.